**Four values a webhook-triggered worker handles, and what each one is for**

A self-hosted worker for Claude Managed Agents (beta, header `managed-agents-2026-04-01`, on the Claude API and Claude Platform on AWS) runs a session's tool calls on your own host. When a webhook wakes the worker, the Python SDK handler works with four values that are easy to confuse.

| Value | Origin | Use |
| --- | --- | --- |
| `ANTHROPIC_WEBHOOK_SIGNING_KEY` | Exported on the handler host; begins with `whsec_` | Verifying incoming payloads |
| `ANTHROPIC_ENVIRONMENT_KEY` | Host environment variable | `auth_token` on the client; `environment_key` on `poller()` and on `handle_item()` |
| `ANTHROPIC_ENVIRONMENT_ID` | Host environment variable | `environment_id` on `poller()` and on `handle_item()` |
| `work.secret` | Each claimed work item | Mounting that session's memory stores |

The signing key guards traffic coming in. `unwrap` receives the decoded raw body together with the request headers and gives back the event. A signature that doesn't verify raises `standardwebhooks.WebhookVerificationError`.

```python
client = anthropic.AsyncAnthropic(auth_token=environment_key)
event = client.beta.webhooks.unwrap(raw.decode(), headers=headers)
```

The environment key is supplied three times: once when `anthropic.AsyncAnthropic` is built, once to `client.beta.environments.work.poller()`, which claims queued work, and once to `handle_item()`, which processes a claimed item.

```python
await client.beta.environments.work.worker(workdir="/workspace").handle_item(
    work_id=work.id,
    environment_id=environment_id,
    session_id=work.data.id,
    environment_key=environment_key,
    work_secret=work.secret,
)
```

The last value is per session, so it isn't exported with the others. A worker that polls through `run()` (Go `Run()`) already holds the secret. A webhook handler does its own claiming and therefore has to pass the secret along: `work_secret` in Python, `workSecret` in TypeScript, `WorkSecret` in Go.